Visitors using a museum's exhibit guide sometimes get only half an answer, and the developer's logs show a gap around the moment the connection opened. In Claude Managed Agents, a session's stream carries only new events, so anything that happened before or between connections has to come from the history. The Python reference client for sessions with async tools opens the stream first and lists the history second:

```python
with client.beta.sessions.events.stream(session.id) as stream:
    history = [e for e in client.beta.sessions.events.list(session.id) if e.processed_at]
    for event in itertools.chain(history, stream):
        if event.id in seen:
            continue
        seen.add(event.id)
        # handle the event
```

The filter keeps only the events whose `processed_at` is set. One event can turn up in both the history and the stream, or again after each reconnect. The `seen` set, keyed by `event.id`, ensures that it is handled once.